Every row in the import log of a first-aid flashcard app says `succeeded`, but a reviewer finds that a few cards about poisons never got their content. The developer had been treating the result type as proof of a usable answer.

With Claude Message Batches, which process many Messages API requests asynchronously, that type doesn't separate answers from refusals. When a safety classifier declines a request, the batch still reports the result as `succeeded`. The sign of the decline sits one level down, in the message's stop reason, which is `refusal`. The import step should therefore read the stop reason before saving a card. In the Python SDK, for one `entry` of the results:

```python
result = entry.result
if result.type == "succeeded" and result.message.stop_reason == "refusal":
    print(entry.custom_id)
```

Batches offer no server-side fallback, so the app then resends those requests to another model itself.